**I capped a model's effort in our Claude Desktop 3P config, but surely developers can just type `/effort` in a Code session and get around it?**

They can't go above it that way. In Claude Desktop on third-party (3P), `maxEffort` on a model's `inferenceModels` entry is the highest effort level offered for that model, and in Code sessions the cap reaches further than the picker's **Effort** control. It also limits Claude Code's own effort settings, such as the `/effort` command or a `CLAUDE_CODE_EFFORT_LEVEL` environment variable. If you set a model's `maxEffort` to `medium`, a developer who asks for a higher level through either of those routes in a Code session on that model is still held to the cap.